Remove Plugin Installation Setting (`DELETE /v1/organizations/plugins/{plugin_id}/installation_settings/{target}`) in the Claude API answers with 404 when the named target holds no installation setting of its own. One example is a Plugin that already inherits its marketplace's default. Such a Plugin has no `organization` setting, so a request with `organization` as the target returns 404. The endpoint belongs to the Plugins API, available only to Claude Enterprise organizations.